Retrieval Augmented Generation (RAG), which gives Claude only the relevant chunks of a document, is at its best with large document collections where precise, contextual answers are needed. Its price is more upfront engineering work than simply including entire documents in prompts. Developers considering RAG should evaluate whether the benefits outweigh the additional complexity for their specific use case.